An internal-tools engineer sketches a weekend project: a small filter that waves through an agent's harmless commands and pings a person for risky ones. Before building it, she asks whether anyone has tried this.

Kai Zhou, a staff software engineer at Nuro, did. Anthropic's August 7, 2026 article recounts that he began prototyping an internal stand-in before Claude Code's auto mode shipped. It was a hook that sent each pending action to a small model, auto-approved the routine 90 percent of the time, and routed anything sensitive to Slack for a human to review. The prototype answered a real tension: engineers hated babysitting approval prompts, yet from a company security and legal standpoint, skipping permissions outright was too dangerous to sanction.

When auto mode shipped, Zhou shelved the project. Auto mode uses a classifier that evaluates each action and blocks potentially harmful ones.